**Replacing, inserting or deleting a Jupyter cell (TypeScript Agent SDK)**

Changing a cell in a Jupyter notebook takes one of three edit modes, `"replace"`, `"insert"` or `"delete"`, given in the optional `edit_mode` field. The tool that accepts it is `NotebookEdit`. Every call must include `notebook_path` and `new_source`, while `cell_id` and `cell_type` (either `"code"` or `"markdown"`) can be left out.

```typescript
const input: NotebookEditInput = {
  notebook_path: "analysis.ipynb",
  new_source: "## Results",
  cell_type: "markdown",
  edit_mode: "insert",
};
```